After a request to archive a Claude Managed Agents memory store on Amazon Bedrock succeeds, the response body describes the store itself, with fields such as `id`, `name` and `archived_at`. A memory store is the named container in which agent memories are kept. The type of this return value from the beta endpoint `POST /anthropic/v1/memory_stores/{memory_store_id}/archive` is `BetaManagedAgentsBedrockMemoryStore`.